`input_transformations` is the array in a Claude API response that shows whether thinking blocks were dropped. With the beta setting `thinking.block_binding.prefix_mismatch_behavior` at `"error"`, on a model that runs the preserved-thinking prefix check such as Claude Fable 5.1, a 200 response with this array empty means no thinking block failed the check or was dropped. The failing outcome is a 400 error stating that the block is bound to a different conversation. Its message begins with the path of the first block that failed.